Most applications need neither the maximum possible intelligence nor the fastest possible response; they benefit from a model that is smart, quick and reasonably priced at once. When balance is the requirement, the Claude family to pick is Claude Sonnet. Claude Opus is the alternative when intelligence comes first, and Claude Haiku is the alternative when speed matters most.